**How to take an interface from idea to code with the Subframe plugin for Claude**

**1. Have a Subframe account ready.** The plugin requires one. Subframe places no limit on MCP tool calls, the calls made to the plugin's tools over the Model Context Protocol, and that holds on every plan.

**2. Gather inspiration.** Subframe starts a design from real apps and landing pages.

**3. Compare variations.** The plugin shows a design canvas in the chat, and alternative versions of a screen sit next to each other there so that you can weigh them directly.

**4. Review and edit fullscreen.** Any design opens fullscreen for review and for visual editing. You can do this on a desktop computer or on a phone.

**5. Build a design system.** A design system is the shared set of parts and styles from which screens are made. In Subframe it consists of code-ready headless components (Radix, shadcn, Base UI) and design tokens held in a theme. Headless components supply behavior without fixed styling, and design tokens are named style values.

**6. Hand the design to a coding agent.** A coding agent can implement Subframe designs in your own codebase. The frontend stack is your choice: the plugin's marketplace listing says that any stack works and names React, Vue and plain HTML as examples. Styling can be done with Tailwind or with CSS.